**Changing models mid-session while in auto mode: what happens if the new one isn't supported?**

The session leaves auto mode and continues in the `default` permission mode. In the Claude Agent SDK, three calls can trigger this when they move an auto mode session to a model that auto mode doesn't support:

* `set_model()`
* `setModel()`
* `applyFlagSettings()`

Auto mode (`auto`) is the permission mode in which a classifier model reviews actions such as shell commands and network requests, and it has model and provider requirements. The change to `default` after one of those three calls requires Claude Code v2.1.299 or later, so check your version before you build logic that depends on it. Once the session is in `default` mode, it stays there until you select a supported model and request auto mode again.